**Plugin traits that leave hooks behind**

*Q: I'm a plugin author. Other plugins' hooks run fine in Claude Desktop SSH remote sessions, but mine don't. I'm testing from a marketplace folder on my laptop, if that matters.*

A: It matters. When a plugin comes from a marketplace that the user added from a folder or file on the device, it runs on the SSH host without its hooks.

Other traits of the plugin have the same effect. Declaring `userConfig` options or declaring dependencies keeps the hooks on the device. A plugin that has a mod is affected too: Claude Desktop omits the entire `hooks` directory, which means the mod doesn't run on the host either.